**Q: I tuned /standup in Claude Cowork until it wrote great on-call handoffs. Can the rest of my rotation use my version, or does everyone have to redo the work?**

You can share it with your teammates. Once you've customized `/standup`, the skill from Claude Cowork's Engineering plugin that generates an update from recent activity, it carries your channel list, your status labels and your team's handoff template. Sharing the skill means that every engineer in the on-call rotation produces the same brief, no matter whose shift just ended. It also means nobody starts a shift blind because the previous person was too tired to write things up.